**Throughput planning for a large Claude Code rollout**

An organization with 500 or more Claude Code users on the Claude Console (API) should plan for 10k-15k tokens and 0.25-0.35 requests per minute for each user. Between 100 and 500 users, the allowance is higher: 15k-20k tokens and 0.37-0.47 requests per minute per person. At 50-100 users it is 25k-35k tokens and 0.62-0.87 requests per minute each. These ranges are the recommended TPM (tokens per minute) and RPM (requests per minute) per user for Claude Code, and they feed into one rate limit shared across the organization.